The import from Claude for Government Web (the web app) into Claude Desktop copies your conversations and the files attached to them. It also copies the projects you created, together with their instructions and the files you added to them. Three things stay behind: files that other people added to your projects, files you added to someone else's project, and projects that other people shared with you.